**What an organization commits to when it gets Enterprise Frontier Safeguards on Claude Platform on AWS**

Enterprise Frontier Safeguards (EFS) is a beta feature that applies to every request to every model in a workspace where it is turned on. Getting access happens at the organization level, before any workspace uses EFS, and its effects reach beyond the workspaces you plan to use.

Access is limited to eligible organizations. A company whose organization Anthropic has not yet approved has to submit an application before anything else. Once granted, EFS covers the organization's own internal use. Extending it to the company's customers requires a separate approval from Anthropic.

Accepting the terms has two direct consequences. The first is that the Compliance API switches on and begins recording activity. This happens for your organization and also for every other eligible organization linked to your profile in the Verification Portal at portal.anthropic.com. An organization that becomes linked to that profile after acceptance can receive the Compliance API as well. The second consequence is a new permission: an Organization Admin becomes able to turn off Anthropic Human Review. That matters because EFS uses a bucket that you own, and customer-owned storage needs Human Review off, which leaves Safety Cases to be reviewed by people at your organization.

The Compliance API change is one-way from the customer's side. In a Claude Console organization that has EFS, you have no means of turning it off yourself. Its reach through the organization hierarchy is limited, however. When the Claude Console organization sits under a parent organization, neither the parent nor the other organizations under that parent pick up the Compliance API from it.